**Q: My Zoom WebSockets integration is broken and I have no idea where to start. Is there an order I should check things in?**

The WebSockets 5-Minute Preflight Runbook in the Zoom plugin for Claude (partner-built, in the anthropics/knowledge-work-plugins repository) lays out five checks in this order:

1. OAuth token generation
2. Subscription configuration
3. Connection URL and auth
4. Runtime reliability
5. Event processing semantics

After those five, the runbook adds three more parts. Quick probes are short tests that confirm the token, the connection and the reconnect path work. A fast decision tree maps symptoms to likely causes. A WebSockets vs webhooks guardrail helps you decide whether WebSockets suit your use case at all. The runbook is meant to be run before deep debugging.